**Fixing a chart by replying to it**

Suppose one colleague requested a signups chart and a different colleague notices that the metric was counted in a way the team doesn't use. The second colleague can write the correction as a reply in the thread, and a redrawn chart follows from it. Any team member is able to do this. Charts posted by Claude Tag, the @Claude added to a team's channel, are corrected in this way.